Knowing that a statement about the Access Transparency log is authentic differs from knowing that the log's past is intact. Authenticity follows from a signature by a key that appears in Anthropic's published key fingerprints. An intact past follows from a consistency proof that links the previously stored statement to the current one, showing growth and nothing else. The second check needs something that the customer retained from the beta transparency log on Claude Platform: the last saved checkpoint.